The WIF reference specifies four areas of Workload Identity Federation (WIF), the feature that authenticates workloads to the Claude API with short-lived identity tokens from their own identity provider. Those areas are environment variables, validation rules, profile configuration and errors. One example of a WIF environment variable is `ANTHROPIC_IDENTITY_TOKEN_FILE`, which is set to the path of a file holding the identity token. One example of a WIF error is the opaque `401` `authentication_error` response with the message `Authentication failed`, returned when a token exchange fails.